Memory is a resource in Claude Managed Agents, and three things characterize it: its shape, its scoping and its lifecycle. Self-hosted sandboxes, those declared with the config type `self_hosted`, bring additional names into play for memory stores. One is `ANTHROPIC_WORK_SECRET`. The other two are the sync-related `memory_sync_interval` and `memory_sync_deletions`.